The `/ip-legal:cease-desist` skill, found in the ip-legal plugin of Anthropic's claude-for-legal repository, does not research citations for the cease-and-desist work it handles. Citation placeholders stay as placeholders, with two exceptions: the user provides the authorities, or a connected research tool returns them. The skill states its reason directly: "Inventing cites is professional responsibility exposure."